**Following one request through a transit-rules assistant built on Claude**

A city bus operator offers riders an assistant that answers questions about fares and luggage rules in full sentences. The operator wants it to stay non-promptable, a Claude Platform classification that needs product-enforced limits. Here is the path of one request.

**The rider asks.** A rider types, "Can I bring a folding bike?" and attaches a file describing the bike. A lightweight model screens the request first, and anything outside the task is declined. Anthropic's guide "Mitigate jailbreaks and prompt injections" shows how to check what end customers send.

**The attachment is handled with care.** Files can carry hidden instructions, as can transcripts and web pages. The operator follows the guidance on indirect prompt injection, the name for instructions smuggled in through such content. Claude is connected only to the tools and data that the task needs, so the driver-scheduling system is left unconnected.

**Claude drafts an answer.** Because the product replies in sentences, Claude answers only from content that the operator controls, which is its rider handbook.

**The reply is checked.** The app uses citations to check the reply against the handbook before displaying it. The lightweight model screens the reply too, since screening covers what Claude returns as well as what riders send.

**Monitoring continues afterward.** Staff watch for replies that go beyond the limit. A rider who repeatedly tries to get around it, for instance by uploading file after file with embedded commands, is throttled or blocked.